**Why doesn't the example's cleanup answer the held wait call?**

*I think I found a bug in Anthropic's Python example loop for async tools on the Claude Messages API. If it errors while holding a `wait` call, nothing ever answers that call. Doesn't that leave a dangling `tool_use`?*

No, because of when the loop stores responses. A response goes into `messages` only after every tool call in it has a result. During a hold, the loop is leaving `wait` unanswered until a running call finishes or the time limit passes, so that response hasn't been stored yet. If the loop stops then, the wait call isn't in `messages` and needs no reply.

A loop that stores responses earlier must answer the held wait call itself when ending calls, and the recommended text is `A result arrived.`